# What Claude reads and what Claude guides: two halves of the self-driving company

The Code w/ Claude 2026 session titled "Claude & the self-driving company" describes an arrangement with two halves. One concerns the information that a company makes available to Claude, and the other concerns the work that Claude steers. The theme of the session is, in the words of its listing, "Making company operations fully legible to Claude."

| | What Claude reads | What Claude guides |
|---|---|---|
| Subject | All unstructured company activity | Product roadmaps, project planning and coordination |
| Named examples | Coding sessions, Slack and calls | The three areas above |
| Defining condition | Kept in a single append-only log | Guided with real authority |

On the reading side, two words define the log. "Single" means that there is one record, shared by coding sessions, Slack and calls alike. "Append-only" means that new entries are added to the record and existing ones are left unchanged. The scope is all unstructured activity, which is the free-form work that does not arrive in predefined fields.

On the guiding side, the session's approach places Claude in roadmap, planning and coordination work. The qualifier attached to that role is "real authority," and it covers all three areas. Both halves are the session's description of the approach, and the listing speaks of Claude without specifying a model version.